State Medicaid policy documents are meant to end up at `data-cache/reference/<q>/policy/<state>/<slug>.{pdf,txt}`, fetched from every `docs[].url` listed in the `state-policy/*.json` configs. The plan has a single `state-policy` handler, added to `fetch-reference.js`, doing that fetching. It follows the crawl's own goal of 51 per-state `<state>.json` files and a completed `STATES.md`. This output target is laid out in `CRAWL.md`, the crawl instructions of the fraud-detection skill in Anthropic's healthcare plugin.